For a model gateway that takes the `bedrock-invoke` or `vertex-raw-predict` request format, a self-hosted Claude Managed Agents server needs to know where in the address the model ID belongs. You mark that spot by writing `{model}`. A `vertex-raw-predict` address has to finish with `/{model}:rawPredict`. The address that receives model calls goes in `inference.gateway.url`, also available as `CMA_INFERENCE__GATEWAY__URL`, which every server running with `inference.provider: gateway` must set.